Looking up candidates, their activities, their offers and the reasons for disqualification from inside an AI interface calls for retrieval tools. For candidates themselves there are `get_candidates` and `get_candidate`. Activities are covered by `get_candidate_activities` and `get_candidate_activity`, an offer by `get_candidate_offer`, and disqualification reasons by `get_disqualification_reasons`. These tools are part of the Workable MCP server, as shown on the Workable plugin's page in the Claude marketplace.